**Auto-trusting whatever the server sends**

To cut down on false alarms, a developer at an event-ticketing platform wrote a fallback: on a signature mismatch, download the key list again, trust everything in it, and carry on silently.

That fallback skips two rules of the Access Transparency transparency log, a beta feature that eligible customers read through the Compliance API. First, a signing key absent from Anthropic's "Published key fingerprints" table is not legitimate, no matter what `GET /v1/compliance/transparency_log/keys` returns. Re-reading the endpoint on an unknown `key_hash` is fine, provided each key's `fingerprint` is matched against the table before use. Second, a checkpoint (the signed statement that commits to the log's entries) that fails the signature check is a verification failure. The job should stop treating it as noise and raise an alert, and the team should report it to its Anthropic account representative or Anthropic support.